A travel-itinerary site built in TypeScript gets a successful reply from Claude, but logging `message.content` shows an array of objects where Yusuf expected the day plan as plain words.

That array is normal. The Anthropic TypeScript SDK returns the reply as content blocks, which are typed pieces of the message. To get at the prose, Yusuf loops with `for (const block of message.content)`, keeps the blocks where `block.type === "text"`, and reads `block.text` from them:

```typescript
import Anthropic from "@anthropic-ai/sdk";

const client = new Anthropic();

const message = await client.messages.create({
  model: "claude-opus-5-6",
  max_tokens: 1000,
  messages: [{ role: "user", content: "Plan one rainy day in Lisbon." }]
});

for (const block of message.content) {
  if (block.type === "text") {
    console.log(block.text);
  }
}
```

Swapping `console.log` for his own rendering function puts the itinerary on the page.